An indie developer is pairing with Claude Code in his terminal when a notification appears: "Fast mode disabled · Out of usage credits". Replies continue, only slower. He waits for the speed to come back by itself in this session, then wonders whether his setup was reset.

Fast mode is Claude Code's quicker, higher-priced configuration, and on subscription plans it bills to usage credits only. When the credits run out in an interactive session, Claude Code retries the rejected request at standard speed and pricing, shows that notification, and turns fast mode off. There is no cooldown to wait for, unlike with the fast mode rate limit.

His saved fast mode preference doesn't change. To turn fast mode back on, he runs `/fast`. Non-interactive runs with `--output-format stream-json` and Agent SDK sessions behave differently: fast mode stays on there.